**Zencoder: Adding Claude to an Existing Agent Company**

Zencoder is a provider of AI agents for software engineering. Andrew Filev founded it, and Anthropic's customer case study on the company describes a global team of 60+ engineers building a platform of enterprise-grade AI coding agents that integrate directly into developer workflows. Its users are professional developers, and they work at organizations ranging from small startups to Fortune 500 enterprises.

The company had been building AI agents for years before it adopted the Claude Code SDK, which the case study also calls the Claude Agent SDK. Zencoder therefore already had deep expertise in agent development, and it found that the SDK complemented its existing capabilities rather than replacing them. In Filev's words: "The SDK enabled us to rapidly add Claude Code alongside our own agent core to deliver an incredibly powerful setup with best-in-class capabilities across all layers."

The product that Zencoder decided to build divided the work between two parties. Zencoder supplied its user experience across multiple IDEs (VSCode and the JetBrains suite) and its 100+ integrations. Claude supplied the agentic core and the inference capabilities of Opus 4.1. Both were combined in a single platform. Filev described the arrangement as letting his team "focus on what we do best, building exceptional developer experiences and tool integrations, while leveraging Claude's inference power for the agentic core."

Filev's goal, as the case study presents it, was to change how enterprise teams approach software development, making AI a natural extension of what developers already do instead of another system to wrangle. He stated it this way: "Zencoder wants to change how software gets built by automating the boring stuff so you can focus on what matters."